`ZoomMtg` and `ZoomMtgEmbedded.createClient()` are the two entry points that the zoom-meeting-sdk-web skill contrasts for the Zoom Meeting SDK for Web. The skill belongs to the partner-built Zoom plugin in the anthropics/knowledge-work-plugins repository. `ZoomMtg` is the object used in Client View, the full-page option with the familiar Zoom UI. Component View, the embeddable option, works through a client returned by `ZoomMtgEmbedded.createClient()`.

```javascript
// Client View
const requirements = ZoomMtg.checkSystemRequirements();
```

```ts
// Component View
import ZoomMtgEmbedded from '@zoom/meetingsdk/embedded';

const client = ZoomMtgEmbedded.createClient();
```